**Our scanned PDFs are named after the patient, with last name and visit date. File names are just labels, not health data, right?**

Don't assume that. For HIPAA purposes on the Claude API, protected health information (PHI) includes any individually identifiable health information, and file names are one of the places where it typically turns up. The usual locations are:

- message content, meaning your prompts and Claude's responses
- attached files, such as images and PDFs
- file names or metadata associated with message content

Your scans can therefore carry PHI in the pages of the document and also in the name and metadata that accompany it. Claude's reply belongs on the list too, since responses are message content just as prompts are.